Browser use tool versus computer use tool comes down to what Claude works with. With the browser use tool, Claude navigates to webpages, reads them and interacts with them. With the computer use tool, Claude is given screenshots of a desktop and acts with the mouse and keyboard. Both tools can be run from Anthropic's Python and TypeScript SDKs through the matching toolset classes, which are in beta.